Task budgets, enabled with the `task-budgets-2026-03-13` beta header, conflict with threshold compaction (beta) on a Claude API message thread. With the header present, the `compaction` summary block might come back with a value in `encrypted_content`. A create request containing such a block is served, but the API does not store it. Do not send the header on a thread that uses the `compact_20260112` edit. If task budgets are needed, send the conversation without `thread`.